**The `/ide` command with JetBrains IDEs**

`/ide` connects a Claude Code session in an external terminal to a JetBrains IDE that has the Claude Code plugin. First start Claude Code in the IDE project's directory:

```bash
claude
```

Next, enter the command and select the IDE:

```text
/ide
```

A successful connection is confirmed with a message like `Connected to IntelliJ IDEA.` Running `claude` in the IDE's own integrated terminal is the other route, and all integration features are active there.